The maintainer of an open-source charting library wants to rename a function across hundreds of files and run the test suite afterward. His home-made script pastes files into a prompt, parses the replies and writes the changes back to disk.

Claude Managed Agents (beta) replaces that plumbing with built-in tools that act inside a sandbox, the place where an agent session runs. The file operation tools offer five actions on sandbox files: read, write, edit, glob and grep. An agent can use glob and grep to find the affected files, read to inspect them, and edit or write to change them. The Bash tool runs shell commands in the same sandbox, which suits the test run. The sandbox can be an Anthropic-managed cloud sandbox or a self-hosted one on the maintainer's own infrastructure.